**Sorting Managed Agents events by what they report**

A developer reading the events of a Claude Managed Agents session can tell the subject of each one from the prefix of its `type`. Text output and tool activity arrive under `agent.`. Changes in the status of a session or thread, field updates, usage snapshots and processing errors arrive under `session.`. The start and end of model inference, along with grader progress on outcomes, use `span.`. The lifecycle of a workflow run uses `workflow_run.`. These four prefixes are the namespaces of the dot-notation naming scheme for received events.